A customer-support platform's team argues about its Claude API bill. One engineer believes repeated prompts are already reused cheaply, another thinks the nightly ticket tagging runs at the bulk rate, and a third blames long replies. Nobody has data.

A profile measured with the Usage and Cost Analytics API settles each claim, using `GET /v1/organizations/analytics/usage` and `GET /v1/organizations/analytics/cost`. It shows the real cache hit rate, found by comparing `cache_read_input_tokens` against uncached input. It shows how much traffic already uses the batch tier, and how input balances against output. It also shows where spend concentrates by model, API key and workspace.

Pulling these reports requires a credential for that API and consumes no tokens. In a Claude Enterprise organization, the key, workspace and batch-share views don't apply.